A spare Linux server sits in the rack at a textile mill, and the IT lead wants to reuse it so that Claude in claude.ai can reach the loom-scheduling MCP server. It has Docker Compose 2.20, cosign 2, and a login that can use Docker but not `sudo`.

The job is a Claude Enterprise MCP tunnel deployed with Docker Compose, and this server falls short. The tunnel stack, the software deployed on the host, has four deployment prerequisites:

- a Linux host or VM with Docker Compose 2.24 or later
- a user with access to Docker and `sudo`
- cosign 3 or later, which checks the release's signatures and provenance
- OpenSSL 3

The lead upgrades Docker Compose to at least 2.24, moves cosign to version 3 or later, obtains `sudo` for the deploying user, and confirms that the OpenSSL version is 3.